# How `effort` and thinking constrain each other in the Claude API

Two request settings interact on recent Claude models. The `thinking` parameter controls whether the model thinks before it answers, and `output_config.effort` sets the effort level, with values such as `low`, `high`, `xhigh` and `max`. Some combinations return a 400 `invalid_request_error`, and the models below fall into two groups.

**Thinking can be off, up to `high`.** Claude Opus 5 and Claude Haiku 5.5 take `thinking: {type: "disabled"}` at effort `high` or lower and refuse it at `xhigh` and `max`. Dropping the field from a Claude Opus 5 request does not produce a thinking-free call: thinking is the default there, so the request runs adaptive. Claude Sonnet 5.5 has the same ceiling for its own off switch, `thinking: {type: "between_tools"}`. At `xhigh` or `max` the 400 reads `output_config.effort 'xhigh' is not supported when thinking is disabled on this model. Use effort 'high' or below, or enable thinking.` That mode also fails when `display`, `budget_tokens` or `block_binding` sits beside it.

Effort must also stay steady while thinking is off. A per-message effort change is a 400 on Claude Haiku 5.5 with thinking off, and on Claude Sonnet 5.5 under `between_tools` (`messages.N: output_config.effort 'low' differs from the 'high' in effect before it; ...`).

**Effort replaces the switch.** Claude Opus 5.5 refuses `{type: "disabled"}` and `{type: "enabled", budget_tokens: N}` at every level, answering `"thinking.type.disabled" is not supported for this model. ...` (or `"thinking.type.enabled"` for a budget). Claude Opus 5.6 and Claude Sonnet 5.6 behave identically, Amazon Bedrock included. Leave `thinking` out and reduce effort:

```json
{
  "model": "claude-opus-5-5",
  "max_tokens": 1024,
  "output_config": {"effort": "low"},
  "messages": [{"role": "user", "content": "Name this ticket's category."}]
}
```